**Before and after: what changes in my Python call?**

*Just show me the diff for leaving extended thinking behind.*

This Anthropic Python SDK request uses extended thinking, with a manual budget on Claude Opus 4.6:

```python
client = anthropic.Anthropic()

client.messages.create(
    model="claude-opus-4-6",
    max_tokens=16000,
    thinking={"type": "enabled", "budget_tokens": 10000},
    messages=[{"role": "user", "content": "..."}],
)
```

The migrated version uses adaptive thinking, where Claude decides how much to reason, and also moves to Claude Opus 5.6:

```python
client = anthropic.Anthropic()

client.messages.create(
    model="claude-opus-5-6",
    max_tokens=16000,
    thinking={"type": "adaptive"},
    output_config={"effort": "high"},
    messages=[{"role": "user", "content": "..."}],
)
```

Three things differ: the model name, the `thinking` value, which loses `budget_tokens`, and the added `output_config`. Treat `high` as an example only. It isn't a translation of the 10000-token budget, so start from the recommended effort levels and compare them on your own evaluations.